A music label's project coordinator pastes an unreleased track list into claude.ai and gets blocked. The next day she opens the chat and the message is still there, so she reports the filter as broken.

The filter worked. Inference hooks, which let a Claude Enterprise organization's AI security server deny governed prompts, keep a denied request from reaching the model; they do not delete it from the product. Each Claude product stores prompts and responses under its own data retention rules, with hooks on or off, and a message blocked on claude.ai remains in the conversation. To carry on, she can edit that message or start a new chat.

The hooks system holds no copy of prompt or response content. It stores the hook configuration and activity metadata, for example verdicts, timestamps and request identifiers.